A support manager sets up a recurring job in a Claude Code cloud session to summarize overnight tickets. She notices that the suggested start time is a few minutes after the hour. It looks untidy to her, so she is tempted to change it to nine o'clock sharp.

The offset is deliberate. A routine is a task that runs on a schedule, and the Claude Code 2.1.283 release (September 25, 2026) changed new routine schedules in cloud sessions to default to a few minutes past the hour. It also added a note that routines set exactly on the hour can start several minutes late.

She wants the summary ready before her morning stand-up, so she keeps the suggested time. The changed default applied to new routine schedules.